`from anthropic import beta_tool` brings in the Python SDK decorator that turns an ordinary function into a runnable tool for the tool runner, the Claude API SDK feature that handles the tool-calling loop through `client.beta.messages.tool_runner()`. `@beta_tool` derives the input schema from the function's signature, so the schema lives next to the implementation:

```python
import json

from anthropic import beta_tool


@beta_tool
def create_calendar_event(title: str, start: str, end: str) -> str:
    """Create a calendar event.

    Args:
        title: Event title.
        start: Start time in ISO 8601 format.
        end: End time in ISO 8601 format.
    """
    return json.dumps({"event_id": "evt_123", "status": "created", "title": title})
```